MCP toolsets in the Claude Managed Agents API (beta) default to the `always_ask` permission policy. An MCP toolset is the `mcp_toolset` entry that gives an agent the tools of an MCP server, and a permission policy controls which tool calls can run. Under `always_ask`, every call to one of those tools waits for your approval until you choose a different policy, either `auto` or `always_allow`. Amazon Bedrock applies another default: an MCP toolset that a request sends without a policy receives `auto` there, or `always_ask` where `auto` isn't available.